**Looking up an agent's setup with AWS credentials**

Arjun's team uses Claude Platform on AWS. He found a curl command for inspecting a scheduled agent, but it points at `api.anthropic.com` with a bearer API key, and what he has in his shell is a set of AWS credentials.

On Claude Platform on AWS, Get Deployment in the Managed Agents beta retrieves the deployment (a configured instance of an agent) from a regional host, with the request signed using AWS SigV4:

```bash
curl https://aws-external-anthropic.$AWS_REGION.api.aws/v1/deployments/$DEPLOYMENT_ID \
    -H 'anthropic-version: 2026-10-21' \
    -H 'anthropic-beta: managed-agents-2026-04-01' \
    --aws-sigv4 "aws:amz:$AWS_REGION:aws-external-anthropic" \
    --user "$AWS_ACCESS_KEY_ID:$AWS_SECRET_ACCESS_KEY" \
    -H "x-amz-security-token: $AWS_SESSION_TOKEN" \
    -H "anthropic-workspace-id: $ANTHROPIC_AWS_WORKSPACE_ID"
```

The region appears in both the hostname and the `--aws-sigv4` value. The access key pair goes in `--user`, while the session token and the workspace ID each travel in a header.